Each time an architecture firm wins a project, an administrator clicks through claude.ai settings to set up a bucket for the new team. The developer of the firm's project-intake tool wants that step to happen automatically.

Claude Enterprise organizations can create groups through the Admin API. `POST /v1/organizations/rbac_groups` takes a `name` of 1–255 characters and requires an Enterprise Admin API key with the `write:rbac_groups` scope. With the Python SDK, where groups sit in the beta namespace:

```python
client = anthropic.Anthropic()

group = client.beta.organization.rbac_groups.create(name="Engineering")
print(group.id)
```

The new group starts empty, with no roles and no members, so the intake tool adds people in later requests using the returned ID. If project titles feed the group name, the tool should keep them within 255 characters. Group endpoints are not available to Claude Console organizations.